Live answers to naturally phrased questions about nonprofit data are what one Claude marketplace listing says its users receive. The technology credited for this is the SKY API, which belongs to Blackbaud, together with the company's MCP integration. Both are named on the claude.com page for the Blackbaud plugin, which presents them as the power behind asking a question in Claude and getting a live reply.